**Decision guide: finding a topic in Anthropic's Prompt Engineering Interactive Tutorial**

Anthropic's Prompt Engineering Interactive Tutorial, in the GitHub repository anthropics/prompt-eng-interactive-tutorial, is designed to be taken in chapter order, but its titles show where each later topic appears.

**Should you use this course at all?** It is unmaintained and was written for retired models. Its README directs readers to "Prompting best practices" and to Claude Academy (academy.claude.com).

**If your topic is a mid-level technique,** look in the four Intermediate chapters:
- Keeping data apart from instructions is Chapter 4, Separating Data from Instructions.
- The format of a response is Chapter 5, Formatting Output & Speaking for Claude.
- Step-by-step thinking is Chapter 6, Precognition (Thinking Step by Step).
- Examples in prompts are Chapter 7, Using Examples.

**If you want a complex prompt for a particular field,** go to Chapter 9, Building Complex Prompts (Industry Use Cases). It covers a chatbot prompt built from scratch and complex prompts for legal services. Financial services and coding also appear there, but those two are marked as exercises, so they are practice material for the learner.

**If your interest lies past ordinary prompting,** turn to the appendix, "Beyond Standard Prompting." It is the place for Chaining Prompts, for Tool Use, and for Search & Retrieval, none of which has a numbered chapter of its own in the table of contents.